**Got a list of my Claude Managed Agents session's files back, IDs and filenames and all. How do I turn one of those into an actual file on disk?**

Hand the file's ID to the Files API download method, then write the result out. This Python example lists the session's files and saves the first one:

```python
files = client.beta.files.list(
    scope_id="sesn_abc123",
    betas=["managed-agents-2026-04-01"],
)

content = client.files.download(files.data[0].id)
content.write_to_file("output.txt")
```

Listing goes through `client.beta.files` because the `scope_id` filter needs the `managed-agents-2026-04-01` beta header, while the download uses `client.files.download`. An output the agent wrote to `/mnt/session/outputs/` can take a moment to be listed, but its upload is complete once it appears. Claude Managed Agents is in beta.